**"The path to an AI-native SDLC: where and how to start"**

Anthropic's article "The path to an AI-native SDLC: where and how to start", dated December 17, 2026, covered the prerequisites and first moves toward an AI-native SDLC, where SDLC stands for software development life cycle. It gave three steps for getting started:

1. Agree on targets.
2. Find your biggest bottleneck.
3. Fix it with one team.